A Legacy Zero Data Retention (ZDR) arrangement doesn't exempt an organization from the test-only period of a workspace that uses Enterprise Frontier Safeguards (EFS). In the EFS beta on Claude Models on Google Cloud (Anthropic managed), Sealed Safety Data might go to Anthropic-managed storage until the workspace's bucket selection takes effect, and this holds with Legacy ZDR as it does without. Such an organization therefore follows the ordinary rule and limits the workspace to test requests containing no sensitive data until the selection is in effect.